The Yelp plugin's listing in the Claude marketplace presents it as something to use for everyday local needs. It marks out the range with examples: finding a contractor or an auto repair shop at one end, and discovering a restaurant and making plans at the other. These examples cover both local services and dining, two areas the plugin is described as helping users discover.